# Worked example: reading the "Daily order report" deployment

A call to `GET /v1/deployments` in the Claude API's Managed Agents beta returns deployment objects. This excerpt comes from the example deployment `depl_011CZkZcDH3vPqd7xnEfwTai`.

```json
{
  "name": "Daily order report",
  "initial_events": [
    {
      "content": [
        {"text": "Compile yesterday's orders into report.md.", "type": "text"}
      ],
      "type": "user.message"
    }
  ],
  "schedule": {
    "expression": "0 9 * * 1-5",
    "timezone": "America/Los_Angeles",
    "type": "cron",
    "last_run_at": "2026-03-16T16:00:09Z",
    "upcoming_runs_at": ["2026-03-17T16:00:00Z", "2026-03-18T16:00:00Z"]
  },
  "budget": {
    "max_list_cost": {"amount": "2500", "currency": "USD"},
    "type": "limit"
  }
}
```

**What is the task?** The `initial_events` array has one `user.message` event, whose text asks for yesterday's orders to be compiled into `report.md`.

**When does it run?** The `schedule` is of type `cron`. Its `expression`, `0 9 * * 1-5`, means 9:00 on Monday through Friday, and its `timezone` is `America/Los_Angeles`, which fits a report produced every weekday morning. The most recent run is recorded in `last_run_at`, and `upcoming_runs_at` lists the next run times.

**What is the spending limit?** The `budget` has `type` `"limit"` and a `max_list_cost`. Its `amount` is a string counted in cents, which makes `"2500"` equal to $25, not $2,500.

**What did the excerpt omit?** The full object also carries `id`, `type` (`"deployment"`), `description`, `status`, `agent` (with `id`, `type` and `version`), `environment_id`, `vault_ids`, `resources`, `metadata`, `async_tools`, `paused_reason`, `archived_at`, `created_at` and `updated_at`.